**Why an MCP server needs a fallback before it elicits input**

Not every MCP client advertises elicitation, the ability to show a native form when a server asks for user input mid-tool-call. A server that uses the feature has to check for the capability and supply a fallback itself, because nothing degrades gracefully on its own. The `build-mcp-server` skill in Anthropic's `mcp-server-dev` plugin puts it as "You MUST check and have a fallback." Without client support, the skill says, the SDK throws `CapabilityNotSupported`.